**Fresh clone, ran `ant apply`, now there are duplicate Claude Managed Agents resources. Why?**

Check whether `claude-lock.json` came with the clone. That file holds the IDs of the resources that `ant apply` created, and without it the next `ant apply` creates duplicates. Keep it beside the definition files, and in a repo commit both the definitions and the lockfile.

Your running app should not depend on the lockfile, though. Copy the IDs it needs (agent, environment, and the deployment for a scheduled agent) into the app's own config or env vars once. Entries are keyed by the path that the plan printed, so the agent's ID is at:

```
resources["./agents/<name>.md"].id
```